**Overriding the API version from a Java interceptor**

*I believe `putHeader("anthropic-version", version)` is the standard way to pin a version inside an interceptor. It worked for us on v2 of the Claude Java SDK. Safe to carry forward?*

Change it during the upgrade. In the Java SDK for Claude API version `2026-10-21`, the client puts the default `anthropic-version` header on the request before your interceptor runs. In v2 the backend added it afterward. Since the header is already present, `putHeader` now adds a second value to it. Call `replaceHeaders` so that your version takes the place of the default:

```java
// v2
request.toBuilder()
    .putHeader("anthropic-version", version)
    .build();

// SDK for 2026-10-21
request.toBuilder()
    .replaceHeaders("anthropic-version", version)
    .build();
```